`messages.create` is the Google Cloud IAM permission behind `POST /v1/messages`, the route that sends a message on Claude Models on Google Cloud (Anthropic managed). Two of the three predefined roles include it: `roles/claude.user` and `roles/claude.admin`. The third, `roles/claude.viewer`, cannot send messages. Because the admin role is the user role plus organization-level permissions, `roles/claude.user` is the narrowest predefined role that carries `messages.create`.